# Code review: the tool layer and its Anthropic TypeScript SDK version

**Pull request summary:** The author upgrades the Anthropic TypeScript SDK to 0.116.0 and proposes several tool features at once.

**Comment 1, approved.** Matching bash tool timeout and abort errors by class works at this version, since 0.116.0 (2026-08-07) made those errors matchable that way. The release also added session budgets, the advisor tool, pinned inference location and skills auto-loading from GitHub, so the planned advisor tool work is covered.

**Comment 2, approved with a note.** Tool addition/removal blocks and `tool_change` events came in 0.115.0 (2026-07-24). The `mid-conversation-tool-changes-2026-07-01` value came in 0.116.0, and it is a beta, so please label it that way.

**Comment 3, approved.** Support for `code_execution_20260120` dates from 0.105.0 (2026-06-18), which also brought lazy parsing of partial tool JSON input in streams. The 20260318 web fetch tool dates from 0.107.0 (2026-06-29). Both are older than the proposed version.

**Comment 4, changes requested.** The description promises the computer use and browser use toolsets. Those were added in 0.119.0 (2026-08-19), three releases after 0.116.0. That release also marked the Files and Skills APIs as generally available (GA).

**Comment 5, changes requested.** Defining tools and structured outputs with Standard Schema relies on helper support from 0.121.0 (2026-08-26). The same version added Organization API endpoints and the `updates` thinking display mode, which was in beta.

**Verdict:** Raise the dependency to 0.121.0 or later, or remove the toolsets and the Standard Schema work from this pull request.